The `bash` tool of an agent in self-hosted Claude Managed Agents is a real shell. It has the permissions and the network access of the worker process, the program that runs the agent's tools. The worker adds no isolation around that shell. Whatever isolation exists is supplied by the thing the worker runs in, such as a container or a VM.